**Is listing a server under `mcp_servers` enough to connect it?** *It seems like the tools should follow automatically.*

No, Claude Managed Agents (beta) needs a pair of entries when you create the agent. The `mcp_servers` array declares the Model Context Protocol (MCP) server with `type`, `name` and `url`. The `tools` array then needs an `mcp_toolset` entry whose `mcp_server_name` is identical to that server's `name`. These are the two arguments in the Python SDK:

```python
mcp_servers=[
    {"type": "url", "name": "github", "url": "https://api.githubcopilot.com/mcp/"},
],
tools=[
    {"type": "mcp_toolset", "mcp_server_name": "github"},
],
```

The link is checked in both directions. The API rejects an agent definition that declares a server no toolset references, and it also rejects one with a toolset naming a server that was never declared.